The MCP Contributor Discord, at discord.gg/modelcontextprotocol, is the real-time coordination channel for people working on the Model Context Protocol (MCP) and its projects. Working groups, interest groups and SDK contributors hold their discussions there. It is also the starting point for talk about the protocol and its design, and for ideas, feature requests and questions. Responses on the server are best-effort.